Claude Duet, a proactive agent in research preview, works on its own computer in the cloud. Because of this, it can keep working after the person closes the app. When something is ready or needs review, Claude Duet sends a notification. Turning on notifications is one of the setup steps, since they are what lets Claude Duet reach the person on their phone.